On a lunch break from her paralegal job, a bar candidate has time for a handful of Contracts questions and wants the results to count toward her longer study schedule.

Session mode in the `bar-prep-questions` skill, from the law-student plugin in Anthropic's claude-for-legal GitHub repository, fits this. The `--session <n>` argument runs a focused session of N questions on a specific subject and tracks her performance. Results are written to `~/.claude/plugins/config/claude-for-legal/law-student/study-plan.yaml` under `session_history`, so the study plan adapts to how she did.

She can start one in ordinary language. The skill lists trigger phrasings such as "let's do 5 questions on Contracts" and "run me 10 Evidence questions", as well as this command:

```
/law-student:session Evidence 10
```